To give an agent in Claude Managed Agents only a chosen few of its prebuilt tools, a developer builds an allow-list: the whole agent toolset is disabled first, and the wanted tools are then enabled one by one.

```
default_config:{"enabled":false}
configs:[{"name":"read","enabled":true}]
```

Removing a single tool takes less work, since the tools start enabled. Dropping `web_fetch`, for example, needs only `configs:[{"name":"web_fetch","enabled":false}]`. The two fields involved are `default_config`, which covers the toolset as a whole, and `configs`, which holds the per-tool entries.